**Q: Claude Code shows little spinner tips. Can our organization mix in its own without losing the built-in ones?**

Yes, through the `spinnerTipsOverride` setting. Claude Code 2.1.247 (August 26, 2026) extended it so that organizations can rotate their own tips alongside the built-in ones. The release added three things to the setting:

- Tip entries with the shape `{id, text, cooldownSessions, priority}`.
- A `tipsFile` option.
- A `label` option.

Each entry in the new shape has four fields, named `id`, `text`, `cooldownSessions` and `priority`. Because your tips rotate alongside the built-in set, adding them doesn't require giving up the standard ones. These additions arrived in 2.1.247, so check `claude --version` on your developers' machines before relying on them.